The screen above a karaoke bar's stage should show one song suggestion from Claude Opus 5.6. The developer's C# code assumes the suggestion is the opening piece of the reply. When it isn't, he tries skipping exactly one piece and taking the next.

Neither position is safe to rely on. When a response read through the Anthropic C# SDK includes thinking, one or more `ThinkingBlock` items come before the `TextBlock` in `Content`, and thinking is always on for Claude Opus 5.6. The answer is found by its block type instead:

```csharp
foreach (var block in response.Content)
{
    if (block.TryPickText(out TextBlock? text))
    {
        Console.WriteLine(text.Text);
    }
}
```

`TryPickText` narrows each `ContentBlock` union to a text block. The LINQ form, `response.Content.Select(b => b.Value).OfType<TextBlock>()`, selects the same blocks however many thinking blocks precede them.